The phase-ordering fix in the archived riv2025-long-horizon-coding-agent-demo, tied to issue #17 and commit `8dfdae7`, replaced grading language in the agent's prompts with phase-completion incentives. The project's CLAUDE.md reports that the agent went from building only a frontend to building in the correct order: shared → infra → backend → frontend. The same file lists `us.anthropic.claude-opus-4-6-v1` as the project's model as of 2026-02-26.